**Q: Do Enterprise connector permissions cover every connector an employee might use? Some run their own locally, and one team has Cowork on a third-party platform.**

They cover neither of those cases. Connector permissions on Claude Enterprise custom roles govern only the connectors your organization has added under Organization settings > Connectors, such as Slack, Google Drive, or Jira. A connector that a member runs locally on their own machine falls outside them, so setting a role to "Blocked" has no effect on it. They also don't govern Claude Cowork when it is deployed on a third-party platform. For that team's third-party Cowork deployment, use MDM instead of role-based connector permissions.